# What Set Up Slack Channel creates, refuses and leaves open to change

Set Up Slack Channel is the request in the Claude Tag API (beta, Claude Enterprise organizations only) that gives a Slack channel a settings record and with it an `slch_` ID. It takes Slack's own workspace and channel IDs.

The request sometimes creates more than a channel record. In a workspace that an organization owns only through a Slack Enterprise Grid, and that has no record yet, the call succeeds and sets up the workspace along with the channel. That workspace starts with no settings.

For a group direct message, it creates nothing. One that isn't set up gets `400`, and so does any setup request for one that includes settings. The single accepted form targets a group direct message that is already set up and omits the settings object; it returns `200` and acts as a read.

What the request sends also affects how durable the resulting ID is. A channel set up with no settings, whether by an empty request, by Claude's first use or by adding Claude in Slack, meets the first condition for replacement. The second is that nobody has since stored a setting or attached a Claude Tag Bundle. A code channel's starting model and a reply mode chosen by a person in Slack don't count as stored, even when a read shows that reply mode. With both conditions met, someone setting the channel up again in claude.ai while read-only mode is off can replace the record.

Replacement is one of only two events that change an ID; the other is removing a channel or workspace and setting it up again. The old `slch_` or `slws_` ID then returns `404`, so keep records keyed by Slack's IDs and look the channel up again.